pypdf is the Python library used in the quick start of the `pdf` skill in the research-agent demo of anthropics/claude-agent-sdk-demos. `PdfReader` opens the file, `len(reader.pages)` gives the page count, and a loop over `reader.pages` appends the result of `page.extract_text()` to a string. The import line also brings in `PdfWriter`.

```python
from pypdf import PdfReader, PdfWriter

# Read a PDF
reader = PdfReader("document.pdf")
print(f"Pages: {len(reader.pages)}")

# Extract text
text = ""
for page in reader.pages:
    text += page.extract_text()
```